**I assumed the `mcp_toolset` in a `tool_addition` block was a stripped-down version. Do I lose `configs` if I add the server later?**

You don't lose it. When you add an MCP connector server partway through a Claude Messages API conversation, the `mcp_toolset` that you place as the `definition` inside the `tool_addition` block is the same object you would otherwise list in `tools`. That includes `default_config` and `configs`. The minimal form looks like this:

```json
{
  "type": "tool_addition",
  "tool": {
    "type": "tool_definition",
    "definition": { "type": "mcp_toolset", "mcp_server_name": "calendar" }
  }
}
```

If you already have a toolset object written for `tools`, use it as the `definition` value. The block goes in a `role: "system"` message. The feature is in beta and needs `inline-tools-2026-09-15` along with one `mcp-client` header, `mcp-client-2026-09-15` or `mcp-client-2026-11-21`.